**I reported a flaw in the Claude for Financial Advisors plugin and want to blog about it. How long does Anthropic ask me to wait?**

Wait until a fix has been released or until 90 days have passed from your initial report, whichever comes first. That is the request in the security policy of anthropics/claude-for-financial-advisors, which follows coordinated disclosure, meaning the reporter holds off on going public for that window. An early fix therefore ends the wait before day 90, and if no fix has shipped by then, the 90-day mark ends it. For its part, Anthropic says it will publish a security advisory on GitHub after a fix is available. Keep in mind that fixes to this reference implementation are best effort and not guaranteed.